Claude Academy's message that you haven't been added to your organization yet means your Claude account isn't attached to the organization's Academy access. Nothing inside Academy can fix this. Your organization's Claude admin has to add you. After the admin has done so, sign out of claude.ai, sign back in, and re-authorize Academy to complete the process.